**Q: With extended thinking on, how do I separate Claude's reasoning from the final answer in Python?**

Loop over `response.content` and branch on `block.type`. In the Anthropic Python SDK, a `"thinking"` block has its text in `block.thinking` and a signature in `block.signature`, a `"redacted_thinking"` block has `block.data`, and a `"text"` block holds the final answer in `block.text`. With `response` returned by `client.messages.create`:

```python
for block in response.content:
    if block.type == "thinking":
        print(block.thinking)
        print(block.signature)
    elif block.type == "redacted_thinking":
        print(len(block.data))
    elif block.type == "text":
        print(block.text)
```

On Claude Sonnet 5.5 (`claude-sonnet-5-5`), `block.thinking` is empty unless the request sets `"display": "summarized"` in the `thinking` parameter. The model may also skip thinking, leaving no `"thinking"` block in the response.